Diagrams on meeting-room whiteboards often run right to the edge of the photo. A note-taking app crops each diagram from boxes Claude returns, and now and then its crop step fails because a corner lies past the photo's border.

A point returned through the Claude API can fall slightly outside the image Claude processed, and rescaling carries that overshoot onto the original. Clamp first: limit x and y to the width and height Claude resized the photo to, then scale up. In Python:

```python
x = min(max(x, 0), resized_w)
y = min(max(y, 0), resized_h)
orig_x = x / resized_w * original_width
orig_y = y / resized_h * original_height
```

The bounds `resized_w` and `resized_h` come from the uploaded photo's dimensions and the limits of the called model's resolution tier. With the clamp ahead of the rescale, no corner can map outside the original photo.